A real-estate portal produces long neighborhood guides on `claude-opus-4-8`. Its developer wants paused guides to be continued, but fears a model upgrade must come first.

No upgrade is required. Resumable Messages, the beta Claude Platform feature for resuming a paused turn (beta header `resumption-2026-10-08`), includes that model among the fourteen it supports:

- Fable: `claude-fable-5-2`, `claude-fable-5-1`, `claude-fable-5`
- Mythos: `claude-mythos-5-2`, `claude-mythos-5-1`, `claude-mythos-5`
- Opus: `claude-opus-5-6`, `claude-opus-5-5`, `claude-opus-5`, `claude-opus-4-8`
- Sonnet: `claude-sonnet-5-6`, `claude-sonnet-5-5`, `claude-sonnet-5`
- Haiku: `claude-haiku-5-5`

If the portal later moves its shorter guides to a Sonnet or Haiku model, the developer should compare the exact model ID with this list. For Haiku, the one supported ID is `claude-haiku-5-5`.